`call_tool()` on a custom Python MCP client class executes a specific tool on a Model Context Protocol (MCP) server. It takes `tool_name`, a string, and `tool_input`, a dict of input parameters provided by Claude. Both go to the `call_tool()` method of the session, the MCP Python SDK's connection to the server, and the result is returned with the type `types.CallToolResult | None`.

```python
async def call_tool(
    self, tool_name: str, tool_input: dict
) -> types.CallToolResult | None:
    return await self.session().call_tool(tool_name, tool_input)
```